Pointing Claude at a specific Claude Academy page works with either a full URL beginning with `https://` or a path on academy.claude.com, for example `/courses/…`, `/tutorials/…`, or `/use-cases/…`. If opening fails, recheck the link or run a search and take the URL from one of the results. A mistyped link makes the Claude Academy connector answer with `not_found`, and the same fix applies to its `invalid_path` error.